Looking up users is the job of four tools in a finance integration that Claude marketplace visitors see tagged "Intelligent finance automation". Two of the tool names spell out a lookup key: an ID in `get_user_by_id`, and a name or email in `list_users_by_name_or_email`. The set is completed by `get_user_myself` and `list_users`. These four user tools are part of the Brex integration for Claude, whose listing names ten tools in total.